The `--scope` option of `claude mcp add` decides who can use an MCP server in Claude Code and which file stores it. It accepts three values:

| Scope | Who can use the server | Where it is saved |
|---|---|---|
| `local` (the default) | You, in one project | `~/.claude.json`, under that project's path |
| `user` | You, in all your projects | `~/.claude.json` |
| `project` | Everyone who clones the project | `.mcp.json`, in the project's root folder |

Pass `--scope user` for a server you want across your own projects, and pass `--scope project` for a server your team should share.